**Q: What's the end-to-end checklist Claude follows for each request in Anthropic's warehouse skill?**

The skeleton of that skill, from Anthropic's June 3, 2026 self-service analytics article, has a seven-step Quick Start Workflow under "PART 1: MUST KNOW (Read First for Every Request)":

1. Check for red flags first: restricted/PII requests, gated domains, and high-stakes asks that need extra validation.
2. Escalate out-of-scope requests to the owning team instead of guessing.
3. Clarify the time period, the segment, and the business decision the request informs.
4. Check for existing dashboards.
5. Identify the data source, preferring governed or aggregated tables.
6. Execute the analysis with required filters and adversarial review.
7. Deliver insights, showing methodology and differentiating observations from interpretations.

Execution comes only at step six, after screening, clarification and the dashboard check.